**Sixty to ninety minutes versus a little over two hours**

By default, a Microsoft Entra `client_credentials` token fetched by an AKS (Azure Kubernetes Service) pod lives between 60 and 90 minutes. That default is not guaranteed, since Continuous Access Evaluation (CAE) or a token-lifetime policy in the tenant may extend it. Anthropic's federation issuer compares the token's lifetime against `max_jwt_lifetime_seconds`. When the Claude Console's **Connect workload** wizard creates the issuer from its **Microsoft Entra** tile, it sets that field to `7500`, enough for default tokens but possibly too short for extended ones.